**Two conditions in one hook filter?**

*Claude Code hook: can I write `"if": "Bash(git *) || Bash(rm *)"`, or pass an array?*

Neither works. The `if` field, which filters when a hook handler runs, holds exactly one permission rule. Claude Code offers no `&&`, no `||`, and no list syntax for combining rules there. When you have several conditions, give each one its own handler. This `PreToolUse` configuration attaches one script to git commands and another to `rm` commands:

```json
{
  "hooks": {
    "PreToolUse": [
      {
        "matcher": "Bash",
        "hooks": [
          { "type": "command", "if": "Bash(git *)", "command": "/path/to/check-git.sh" },
          { "type": "command", "if": "Bash(rm *)", "command": "/path/to/check-rm.sh" }
        ]
      }
    ]
  }
}
```

Matching hooks for an event run in parallel, so a Bash command that satisfies both rules triggers both handlers.